**Q: Once a Claude prompt cache entry expires, does anything from it stick around?**

The data held for the entry is promptly deleted after expiry. While the entry is live, KV cache representations and cryptographic hashes are held in memory for the cache TTL, the entry's lifetime, which is 5 minutes by default or 1 hour if you choose the longer duration. Your prompts and Claude's outputs are not stored. Prompt caching is eligible for zero data retention (ZDR), with one caveat: restrictions apply to Covered Models, so ZDR eligibility for the feature is not unconditional across every model.